The lesson reflection on strong teams in Claude Academy's course "Building Effective Human-Agent Teams" poses two questions to someone whose team is adopting AI agents. The first reads, "Which recurring job on your team has no clear owner today?" The second reads, "Who on your team would say yes or no to an agent's unrequested proposal?"